Setting the `Proxy-Authorization` header through `ANTHROPIC_AUTH_TOKEN` or `apiKeyHelper` stopped being possible in Claude Code with version 1.0.37, which removed that ability. Skipping the screen where a login method is selected, by contrast, had become possible five version numbers earlier, when Claude Code 1.0.32 introduced a setting for it named `forceLoginMethod`.